**Append the change instead of editing the top**

A code-review bot on the Claude API has many turns in its prompt cache when it must start following a new style rule and gain a linting tool. Its cached prefix keeps matching if the tools and top-level system prompt stay as first sent. On a supporting model, the bot appends a `{"role": "system"}` message: the rule goes in as text, and the tool goes in a `tool_addition` block, given the `inline-tools-2026-09-15` beta header and an accepting platform (some conditions still produce a cache miss). The feature is the mid-conversation system message, unavailable on Claude Sonnet 5.